Schema complexity limits on the Claude API are higher for Claude Opus 5.6 than for Claude Opus 5.5. One of these limits is the number of strict tools, meaning tools that use strict tool use, that a single request can contain. Claude Opus 5.6 allows 256 strict tools per request, while Claude Opus 5.5 allows 20.